Enterprise Admin API keys made in claude.ai are valid for the creator's organization only. When a program works with several organizations under one parent organization, and that parent isn't enrolled in Centralized Management, you create a separate key in each organization. The limit doesn't remove anything from keys already in place: an existing claude.ai or Claude Console key that works across all organizations keeps that access.